**Q: I'm writing a permission update in the TypeScript Agent SDK and want it to last only for the run I'm in. How do I say that, and what are my other choices?**

Set the update's `destination` to `"session"`, which targets the current session only. Every `PermissionUpdate` operation has this field, and its type offers five values:

```typescript
type PermissionUpdateDestination =
 | "userSettings" // Global user settings
 | "projectSettings" // Per-directory project settings
 | "localSettings" // Local project settings
 | "session" // Current session only
 | "cliArg"; // CLI argument
```

Choose `"userSettings"` for global user settings, `"projectSettings"` for per-directory project settings, and `"localSettings"` for local project settings. The fifth value, `"cliArg"`, stands for a CLI argument.